**Queued edits in the Claude Code VS Code extension**

Queued edits in the Claude Code VS Code extension began sharing a single wait for new problems in Claude Code 2.1.327, dated November 17, 2026. The purpose was speed when Claude makes several edits in a row. The trade-off concerns timing: because the wait is shared, a problem may be reported along with a later edit.